Departure boards at a ferry terminal load their timetable from a file named `output.csv` on disk. The timetable sits on Claude Platform under a file ID, and a small C# utility has to put a copy where the boards can find it.

The Files API handles the fetch, and a stream copy does the writing:

```csharp
using System.IO;
using Anthropic;

AnthropicClient client = new();

using var download = await client.Files.Download("file_011CNha8iCJcU1wXNR6q4V8w");
await using Stream body = await download.ReadAsStream();
await using FileStream target = File.Create("output.csv");
await body.CopyToAsync(target);
```

`Download` returns an `HttpResponse`, held here in `using var download`. `ReadAsStream()` opens its body, `File.Create` makes the local target, and `CopyToAsync` moves the content across. The utility sends no beta header, as the Files API is out of beta, and it needs Anthropic C# SDK 12.41.0 or later.